**Typewriter effect for a terminal chatbot in Python**

*Hobby project here! I'd love Claude's words to appear in my terminal while it's still writing, like someone typing. Do I need to pick apart the server-sent events myself?*

No event parsing is needed for this. The Anthropic Python SDK exposes the text pieces of a streamed Messages API response through `stream.text_stream`, which you iterate inside the `with` block:

```python
client = anthropic.Anthropic()

with client.messages.stream(
    max_tokens=1024,
    messages=[{"role": "user", "content": "Hello"}],
    model="claude-opus-5-6",
) as stream:
    for text in stream.text_stream:
        print(text, end="", flush=True)
```

Each pass of the loop gets the next piece of text from `claude-opus-5-6`. Passing `end=""` keeps the pieces joined without added line breaks, and `flush=True` pushes each one to the screen right away.